Freedom Forever's permit email processing agent is the solar installer's highest-volume deployment on Claude Agent SDK. In its first month of production it processed approximately 19,000 emails, handling communications from hundreds of utility companies, according to Anthropic's case study. The agent categorizes each incoming message, for example as an inspection communication, receipt confirmation, payment requirement or correction request, then extracts the relevant data and takes appropriate action.